An internal analytics dashboard and a marketing page have different visual needs, yet a loose brief for either might come back from Claude Sonnet 5 in the same look. That look can read well for certain briefs while fitting poorly on dashboards, developer tools, enterprise apps, and fintech or healthcare products. What is happening is that Claude Sonnet 5 might settle into a consistent house style, its default visual style, whenever a frontend or design request is open-ended.